**Shared Claude chats and MCP tool data**

*My Claude chat made several MCP tool calls that pulled back a lot of records. If I share it, can viewers dig into the raw tool results, or only read the final answer?*

Viewers can't get at the raw results. In a Claude chat that uses MCP (Model Context Protocol) integrations, the data retrieved by the tool calls is hidden in the shared snapshot, which is the copy of the conversation that people open through your link. That underlying tool call data stays private. The conversation and the final chat output are visible, however, so any details from those records that Claude wrote into its responses can be read by whoever views the snapshot.